**A colleague claims that leaving old reasoning in the conversation makes Claude's answers worse. True? What's the real tradeoff?**

Your colleague is mistaken about quality. Keeping earlier thinking blocks in the context has no negative effect on model performance. It also has a benefit on the Claude API: kept blocks allow prompt cache hits across a conversation. The real cost is space. On a model that keeps thinking from all earlier turns by default, such as Claude Opus 5.6 or Claude Sonnet 4.6, those blocks use more of the context window, and they are billed as input. If window space gets tight, thinking block clearing changes how much is kept, and token counting measures the conversation before you send it.